Before approving a plugin for his team, an IT administrator at a manufacturing company wants to know whether any part of it passes information outside Claude. He opens the Claude marketplace listing for the Timebase Atlas plugin, which works with Timebase Atlas, a knowledge graph for industrial data, and reads the list headed "What’s included". The first entry answers his question. It is a component named Atlas, and the listing marks it with the label "Sends data to another service". He records in his review notes that the Atlas component of the Timebase Atlas plugin sends data to another service, and then reads through the remaining components.